**Do messages count toward a project after the chat moves into Cowork?**

*Our people start in a project chat and continue in a Cowork cloud session. Claude Enterprise Analytics API project numbers seemed to stop there.*

They were undercounted. Get Chat Project Usage left out some messages in project chats, and messages sent after a chat moves into a Cowork cloud session (a sandbox where Claude runs code) were one example. A fix announced on November 23, 2026 was scheduled for November 24 and was to count most of them, so `message_count`, `distinct_conversation_count`, and `distinct_user_count` could rise and more projects could appear. List User Activity filtered by `project_id` was to change likewise. It applied to data for November 20, 2026 (UTC) and later, and earlier days weren't recounted.